An engine, a plane and a pilot stand for three parties in one quote from Anthropic's announcement of Claude for Financial Advisors, its suite of connectors and skills for advisors. Anthropic takes the role of the engine, and the advisor is "always the pilot." The quote adds that the outcome is returned time for advisors, not one more dashboard. The firm that offered the metaphor, and cast itself as the plane, is Dynasty.